**When Agent Proxy prefers an allowed domain in Claude Tag**

Agent Proxy, which attaches credentials to Claude's requests in Claude Tag, uses an allowed domain entry instead of a federated connection for the requests the entry allows in either of two cases. In the first, the entry applies at a narrower scope than the connection, such as the channel when the connection applies to the workspace. In the second, both apply at the same scope and the entry was added before the connection. A bundle that reaches the channel through a channel rule counts as applied at the channel. The entry attaches no credential.